Kofi asked an admin to swap in a fresh private key and webhook secret for the company's code server connection. The admin said it was done, and Kofi wants confirmation beyond a chat message.

He can check the Compliance API activity feed. A `ghe_configuration_updated` activity, which `GET /v1/compliance/activities` returns when an admin updates a GitHub Enterprise (GHE) configuration, reports replacements through five boolean flags:

- `custom_ca_certificate_updated` for the custom CA certificate
- `github_app_client_secret_updated` for the GitHub App client secret
- `github_app_private_key_updated` for the GitHub App private key
- `webhook_secret_updated` for the webhook secret
- `read_replica_hostnames_updated` for the read replica hostnames

Kofi looks for `github_app_private_key_updated` and `webhook_secret_updated` set to `true`. Each flag is optional and can be null, and it describes that one update only. The secret values themselves are never recorded.